**Worked example: closing out Step 3 for a drug protocol**

Suppose a protocol writer is using clinical-trial-protocol, the Claude Code skill in Anthropic's anthropics/healthcare GitHub repository, to draft a preliminary protocol for a drug. Step 3 (Intervention Details) has just produced its two sections, and its instructions tell Claude to run quality checks before finalizing.

**Wording and dosing.** The skill handles both devices and drugs, so one check asks whether the right terminology appears. For this trial, the text should use drug terms correctly. Another check asks whether the dose modifications section suits the intervention type, which here is a drug.

**Length.** The expected output is roughly 1,200 lines, a length that the checklist says should be appropriate for complexity. The step covers Sections 6-7 and nothing else, which keeps it inside token limits.

**Draft and metadata.** Claude is to confirm that the content was appended successfully to the existing protocol draft and that the whole protocol now holds Sections 1-7. It is also to confirm that the metadata, a JSON tracking file at `waypoints/02_protocol_metadata.json`, was updated correctly. In the skill's example of that file, the status fields read as follows after Step 3:

```json
"protocol_status": "intervention_complete",
"step_2_status": "completed",
"step_3_status": "completed",
"step_4_status": "pending",
```

**What remains.** The pending status for Step 4 reflects that the writer does not yet have a full protocol. Assessments, statistics and operational content are still missing, and Step 4 adds them to complete the document. The skill's README warns that its protocols are preliminary and do not constitute official FDA or IRB determination or approval.